Whether Claude is accessed through Amazon Bedrock, Claude Platform on AWS, Google Cloud or Microsoft Foundry, the beta Anthropic Rust SDK supplies a dedicated client. Each one needs its Cargo feature turned on, and its module is imported from `anthropic::platforms`. This program assumes the `vertex` feature and sets a region and a project:

```rust
use anthropic::platforms::vertex;

#[tokio::main]
async fn main() -> anthropic::Result<()> {
    let client = vertex::ClientBuilder::from_env()
        .region("global")
        .project("my-project")
        .build()?;
    Ok(())
}
```